`thinking_delta` events, which carry the summary of Claude's thinking in a Claude API stream, do not arrive at an even pace. With `display` set to `"summarized"` in the `thinking` field, the summary can come in large chunks separated by pauses. An application that prints each delta on arrival may therefore show a sizeable passage, then nothing for a moment, then another passage. Claude Opus 5.6 and Claude Sonnet 5.6 add a further timing difference: their summary arrives after the reasoning ends.